Priya maintains a small web app on her own and has noticed that the end of every coding session goes the same way: stage the files, think up a message, push, open a pull request. She wants those steps to take less typing without her history turning into a jumble of styles.

Commit Commands, a plugin listed in the Claude marketplace on claude.com, is built for this part of the job. It streamlines git workflows with commands for committing, pushing and creating pull requests, and it automates common git operations. Its commit messages are written by AI, and the listing says they match the repository's existing style conventions. For Priya, that means the messages it drafts are meant to follow the pattern her past commits already use.